**Q: I figured the Claude Code plugin for commerce agents was a separate download that works standalone. Do I even need the blueprint repo?**

You do need it. The plugin ships with Claude for commerce, Anthropic's open-source blueprint for shopping and merchant agents, and it works by reading the cloned repository as its reference. From that reference it builds a commerce agent against your own systems rather than the fictional data in the blueprint's examples.

So clone https://github.com/anthropics/commerce-agents first, then follow the installation instructions for the Claude Code plugin in the repository README. What you are building on is a reference implementation meant to be forked and adapted, not a supported product or hosted service.